**Q: Two configs of my Claude app show nearly identical latency in the hill-climb report, yet our target is p95. Are they tied?**

The report can't settle that, because its latency column is a mean. Matching means don't show that the 95th percentiles match. Compute your chosen percentile from the per-task rows in `results.jsonl`, once per configuration. A nearest-rank version in Python:

```python
import json, math

with open("results.jsonl") as f:
    values = sorted(json.loads(line)["latency_s"] for line in f if line.strip())

p95 = values[math.ceil(0.95 * len(values)) - 1]
print(p95)
```

Compare those values. The runner scaffold's `latency_s` excludes retry waits and failed attempts, so track them separately if retries might contribute to the slow tail.